"Browse skills" is the option in Claude that opens the directory of available skills, the folders of instructions, scripts, and resources that Claude loads for specialized tasks. To reach it, a user goes to the skills page, clicks "+", and then clicks "Browse skills". The directory is the place to discover which skills are on offer.